**Typing a Security posture attestation activity in TypeScript**

A service that reads the Compliance API's Activity Feed needs a type for `org_security_control_attestation_updated`, the activity that logs a change to an organization's attestation for a control on the Security posture page.

```typescript
interface AttestationActivity {
  id: string;
  type: string;
  created_at: string;
  organization_id: string;
  organization_uuid: string;
  actor: { type: string; [key: string]: unknown };
  control: string;
  action: string;
  status?: string | null;
  previous_status?: string | null;
  review_date?: string | null;
  [key: string]: unknown;
}
```

The first six members are standard Activity object fields. The next five are the strings that this type adds. Among them, `status` carries the attestation's value and `review_date` its end date.

Three members are both optional and nullable, since a missing key and `null` must be handled identically. A cleared attestation has no `status`. An `attested` action has no `previous_status`. `review_date` is left out after a clear or a save with no end date. The `??` operator covers both cases: `activity.status ?? null`.

A union of literals for `status` looks tempting, given its three documented values: `completed` (Completed), `accepted_risk` (Accepted risk) and `control_failed` (attested as Failed). Plain `string` is the better choice, because unlisted values of any field should pass through. The index signature lets unexpected fields arrive and be ignored. `control` is an opaque identifier such as `oauth_conditional_access`, so the code should not split or interpret it.

No member gives the kind of control, because the feed never states whether one is automatic, manual or information-only. Reviewed, the value on an information-only control, shows up as `completed`.

Anthropic's sample activity fits the type. Its `user_actor` has `email_address`, `user_id`, `ip_address` and `user_agent`, and its added fields are `"control": "directory_sync_enabled"`, `"action": "attested"` and `"status": "accepted_risk"`. The `previous_status` and `review_date` keys are both missing.